**Is session metadata editable on self-hosted Claude Managed Agents when a gateway is involved?** *Our server passes some metadata keys along to obtain short-lived gateway tokens, and I want to change one value mid-session.*

The keys that your server forwards can't change after the session exists. An update that changes one of them returns a `400` error, and so does an update that adds or removes one. Omitting a forwarded key at the start and filling it in later counts as adding, so that fails too.

Work out the values of every forwarded key ahead of time and set them in the request that creates the session. The restriction covers the metadata keys that your server forwards to get those tokens.